# Handover note: forward proxy settings for our Claude Enterprise MCP tunnel

To the engineer taking over: our network sends outbound traffic through a forward proxy, so the Docker Compose tunnel stack has a few extra values. A network without a forward proxy needs none of them.

**The variable.** `HTTPS_PROXY` carries the forward proxy's address to the setup component and the tunnel client, and its value begins with `http://`. Leave `HTTP_PROXY` unset. There is no `NO_PROXY` either, since connections to Anthropic are the only ones that use the forward proxy. If the network team starts requiring credentials, ask first for a rule that lets the stack through without them.

**Where it sits.** In `docker-compose.yaml`, `tunnel-client` already had an `environment` key, while `setup` needed a new one:

```yaml
  setup:
    environment:
      HTTPS_PROXY: http://proxy.example.corp:3128

  tunnel-client:
    environment:
      TUNNEL_ID: ${TUNNEL_ID:?}
      HTTPS_PROXY: http://proxy.example.corp:3128
```

A deployment that deleted `setup` in order to use its own server certificate edits only `tunnel-client`.

**The images.** `.env` has four variables. `TUNNEL_ID` (like `tnl_01...`) and `TUNNEL_DOMAIN` (like `abc123.tunnel.anthropic.com`) identify the tunnel, and any further install of it uses those same two values. `PROXY_IMAGE` and `TUNNEL_CLIENT_IMAGE` normally point at `tunnel-gateway` and `tunnel-client` under `us-docker.pkg.dev/anthropic-public-registry/images/`, each by digest, or at the copies in a private registry.

When an image has been built for the forward proxy, its variable points at that build in the form `<repository>@<digest>`: `PROXY_IMAGE` for `tunnel-gateway`, and `TUNNEL_CLIENT_IMAGE` for `tunnel-client`. Every host that runs the stack must be signed in to our registry.